# Troubleshooting social-content-engine: symptom and cause

The social-content-engine skill, part of Anthropic's small-business plugin, drafts captions, generates Canva designs and stages posts in HubSpot. Each entry below pairs a visible problem with the cause that the skill gives for it.

**The design shows a placeholder landscape instead of the product photo.** One cause is that the photo upload had not finished and the upload's `job_id` went into the autofill data (the values that fill the Canva template) in place of the `asset.id`. The skill has Claude confirm an `asset.id` for every image field before it calls `POST /autofills`.

**Images appear as gray "Show Image" placeholders.** Canva's autofill response returns authenticated CDN URLs from `design.canva.ai` that last only minutes. When they are embedded as markdown images, as in `![Hero 1](https://design.canva.ai/xxx)`, they have expired by the time the message is shown.

**Colors or fonts are wrong across the batch.** Canva Pro/Teams users have no brand-template API access, and a template guessed by name can be the wrong one, leaving the owner to redo the work in Canva by hand. Claude is told to list candidate templates from the owner's library and ask.

**Later captions sound like generic marketing copy.** This is caption voice drift. In a single pass of 12–20 captions, the early ones follow the brief's voice markers and the later ones tend to slip, and owners notice immediately.

**HubSpot returns a validation error.** It rejects any post whose `scheduledAt` is in the past; the skill's example shows a 400. This can occur when the calendar was built earlier and staging happens after some dates have gone by.